An HR coordinator knows a week ahead who belongs on which team at a workshop, and she asks a colleague to script the meeting so the groups exist before anyone joins. The Breakout Rooms reference in the Zoom plugin (Anthropic's knowledge-work-plugins repository) shows how to pre-assign breakout rooms, Zoom's smaller participant groups, with the REST call `POST /v2/users/{userId}/meetings`:

```json
{
  "topic": "Team Workshop",
  "type": 2,
  "settings": {
    "breakout_room": {
      "enable": true,
      "rooms": [
        {
          "name": "Team Alpha",
          "participants": ["user1@example.com", "user2@example.com"]
        },
        {
          "name": "Team Beta",
          "participants": ["user3@example.com", "user4@example.com"]
        }
      ]
    }
  }
}
```

Inside `settings.breakout_room`, `"enable": true` accompanies a `rooms` array, and each room has a `name` and a `participants` list of email addresses.

One step cannot be scripted this way. Pre-assigned rooms are not auto-opened, and there is no REST API to auto-open them. The host must open the rooms manually when the meeting starts.